The XLSX workbook of the cash-flow-snapshot skill, in Anthropic's small-business plugin, is produced on every run. Claude is told to read `xlsx/SKILL.md` first and then build three sheets: Summary, Detail and Risks. The Risks sheet lists the flagged risks, each with its dollar impact and the forecast window it affects. The file is saved under this name pattern:

`cash-flow-snapshot-[YYYY-MM-DD].xlsx`